Compliance Access Key scopes map to claude.ai Security posture data in the Compliance API as follows:

* `read:compliance_activities` reads Activity Feed activities, the history of attestations.
* `read:compliance_org_data` allows calls to the results endpoint, which reports current control results.
* `read:compliance_org_data` together with `read:compliance_user_data` reveals the endpoint's `attested_by`, the user ID of the person who attested, where the endpoint returns it.

A key with `read:org_audit` needs none of the others for these three reads.